Comparing conversion rates or other binary outcomes between two groups calls for a z-test for proportions. When the same entities are measured before and after, the matching choice is a paired t-test. For the averages of two separate groups with normally distributed data, it is an independent t-test. These pairings of scenario and test come from the statistical-analysis skill in the Data Analyst plugin, which Anthropic publishes in the anthropics/knowledge-work-plugins repository.